**Briefing: questions and answers on the Context7 plugin**

*What problem is it meant to address?*
According to the Context7 listing in the Claude marketplace, large language models (LLMs) commonly suffer from outdated training data, which leads to hallucinated APIs and deprecated code patterns. The listing says that Context7 solves this problem by supplying current documentation drawn from source repositories in place of stale information.

*Whose server is it, and what does it deliver?*
The plugin provides Upstash's Context7 MCP server, where MCP is the Model Context Protocol. It is built for up-to-date documentation lookup. What it delivers is version-specific documentation together with code examples, pulled directly from source repositories into the LLM's context.

*Where does the server run?*
It is hosted remotely by Context7. The plugin connects to it at https://mcp.context7.com/mcp.

*Does a user need Node.js on their own machine?*
No. Neither local Node.js nor npx is required, since the plugin uses the hosted remote server.

*Is there an authentication step?*
Yes. The user authenticates with Context7 when prompted.

*How does a user invoke it?*
The user adds the words "use context7" to any prompt that needs current documentation.

*How many installs did it have?*
The marketplace listing for Context7 showed an install count of 417,801.